**Chat files travel with a shared chat artifact**

Colleagues who receive a legacy chat artifact from you on a Claude Team or Enterprise plan can also reach the files and attachments in the chat that produced it. Look through those for sensitive documents first. Once you're comfortable with what the chat contains, open the artifact, click "Share," and finish with the option named "Share & copy link."